**Picking the client for an Anthropic-operated Claude API on Google Cloud**

When Anthropic operates the Claude API for your Google Cloud project, the Anthropic SDK client you want has `GoogleCloud` in its name in every SDK, with Go spelling it all lowercase. Ruby code uses `Anthropic::GoogleCloudClient`, PHP code `Anthropic\GoogleCloud\Client`, Java code `GoogleCloudBackend`, Go code `googlecloud.NewClient()` and C# code `AnthropicGoogleCloudClient`. All are language forms of `AnthropicGoogleCloud`, the client for Claude Models on Google Cloud (Anthropic managed).